**Worked example: one unhappy customer, start to finish**

Suppose a shop owner uses the review-reputation skill in Anthropic's Small Business plugin. One modest-spending customer complained about shipping, left a bad public review, and has not ordered since. The skill's rules touch this hypothetical customer in four places.

First comes the feedback report, where complaints are grouped into themes. The skill tells Claude to support a theme with verbatim quotes tagged by source. Its own sample looks like this:

> **Theme: Slow shipping** (8 signals)
> "Ordered 2 weeks ago and still nothing — this is unacceptable." — [Gmail]
> "Package was 10 days late and support never responded." — [Zoho Desk]

A summary such as "Customers reported that deliveries arrived later than expected" is the version to avoid, because the owner needs the customers' words, not Claude's interpretation, and paraphrase destroys the report's credibility.

Second is the list of customers who have gone quiet. Modest spending would ordinarily rank this person low, but a bad review followed by silence puts a customer at the top regardless of value. The skill's reason is that this customer said what was wrong and left anyway.

Third is the public reply. Even if the owner's records contradict the review, Claude is told not to argue. The draft corrects one factual point, gives a real contact route, and ends in under 60 words, because the next customer reading the exchange is the true audience and a well-evidenced rebuttal still loses that person.

Fourth is approval. Claude places the draft next to the review and posts only after the owner says yes to that one. If other replies are waiting, each is approved on its own, since batch approval is how the wrong response goes live.